**What a skipped setup step looks like in StockPilot**

Leaving the API key out of `.env`, so that `ANTHROPIC_API_KEY` is unset, produces `anthropic.AuthenticationError`. Skipping data generation leads to `FileNotFoundError: data/products.csv`, cured by `uv run seed`. Using the starter agent before it has been deployed to Claude Managed Agents gives `error: agent 'starter' not deployed`, and the remedy is `uv run deploy starter`. These symptom-and-fix pairs are recorded in the CLAUDE.md of StockPilot, Anthropic's Code with Claude 2026 workshop on decomposing an inventory agent.